**When `permissionMode`, `hooks`, or `mcpServers` has no effect on a Claude Code subagent**

A Claude Code agent file can set `permissionMode`, `hooks`, or `mcpServers` in its frontmatter and still see the settings do nothing. Check where the file was loaded from. For security, these three fields are disregarded on any agent loaded from a plugin. The fix for a user is to place a copy of the file in `~/.claude/agents/` or in the project's `.claude/agents/`. The limit belongs to plugin subagents, meaning subagents that installed plugins provide.